Web results are often wrong or lack the context an advisor needs, and unvetted content that sways a client's decision is a liability. That is the reasoning Anthropic's `/pre-meeting` skill gives for keeping recalled material, fetched links and searches Claude starts on its own out of a prep document, though a search the advisor requests counts as theirs. The skill, part of the Claude for Financial Advisors plugin, accepts outside material from a vetted provider that is connected and uses none when there is no such connection.